A request such as "Get the Crashlytics issues from the last 24 hours" or "Deploy my Firebase hosting configuration", typed in plain language, is how a user puts Firebase tools to work in Claude Code. Other suggested examples are "Query all users from my Firestore collection", "Send a test notification via Cloud Messaging" and "Show me the latest Cloud Functions logs". Claude Code gains the tools behind these prompts automatically after installation of the Firebase plugin from the Claude plugin marketplace.